**I'm new to tracing. Can I see the actual conversation in a Claude Managed Agents turn span, or only timings?**

The `anthropic.session.turn` span from the Claude API has three attributes marked as Content. Each is a JSON string in an OpenTelemetry schema.

- `gen_ai.system_instructions` follows `SystemInstructions` and holds the system prompt in effect for the turn. It appears only on a thread's first turn.
- `gen_ai.input.messages` follows `InputMessages` and holds the turn's input events: user messages, tool results, `system.message` events and messages from other threads.
- `gen_ai.output.messages` follows `OutputMessages` and holds the output events: the agent's messages, tool uses and tool results.

On an advisor thread, the system instructions and input messages are both left out.